**Q: My Claude export email came on Monday. Can I leave it until the weekend to download?**

No, the link will be dead by then. A Claude data export download link expires 24 hours after it's created. It may also work just one time, so download the file as soon as the email arrives. Missing the window is usually easy to fix: run the export again from Settings > Privacy on the web app or Claude Desktop, and you'll get a fresh link. The exception is a link that was emailed to you because your personal account closed. That export can't be repeated, so contact Support soon if that link has expired.